The skill-development skill in the plugin-dev plugin says that implementing a skill begins with its reusable resources: the `scripts/`, `references/` and `assets/` files identified during planning. This may require user input. For a `brand-guidelines` skill, for instance, the user may need to supply brand assets or templates for `assets/`, or documentation for `references/`. Example files and directories that the skill does not need should be deleted, and only the directories actually needed (references/, examples/, scripts/) should be created.